In Claude Managed Agents, the developer product configured on the Claude Platform through the Managed Agents API, three concepts divide the setup. An agent is defined by its model, system prompt, tools, MCP servers, and skills. An environment chooses where the agent's sessions run, either a cloud sandbox or a self-hosted sandbox on your own infrastructure. A scheduled deployment runs the agent on a cron schedule.